**Are test-case transcripts saved in the hillclimb baseline?**

*Since the analyzer shouldn't see test cases, I figured `baseline/` only stores transcripts for the train split. Right?*

Traces are saved for every case. The restriction is on what gets handed over: the analyzer, which reads transcripts and proposes changes to your Claude app, receives only the train ones. In the default `/claude-api hillclimb` working directory, the starting-point run is stored like this:

```
baseline/
  results.jsonl        # one JSON object per (case, rep)
  summary.json         # per-variant header
  traces/
    <id>_rep<k>.json   # full transcript, one file per rep
```

A rep is one repetition of a case, so a case run twice has two objects in `results.jsonl` and two trace files.